**Q: Claude Code froze in the middle of a command. What do I press?**

Press `Ctrl+C`, which cancels the current operation. That is the first step in the entry "Commands Hanging or Freezing" of the troubleshooting guide in Anthropic's claude-code-monitoring-guide repository, which covers Claude Code becoming unresponsive during operations. If Claude Code is still unresponsive afterward, the guide says to close the terminal and restart. The same entry adds a terminal keybinding fix for JetBrains IDEs (IntelliJ, PyCharm) where the ESC key is not working. A hang that starts after telemetry is enabled has its own entry in the guide, which suggests a clean installation and clearing the cache and config.